Investing, operations and portfolio management mark the range across which one firm says Claude serves as a core tool for delivering value. The firm attributed its adoption of Claude to strong coding capabilities, agentic reasoning and continual advances in the underlying models and key features. That account comes from Carlyle, which described Claude as a key part of its AI technology stack.